`items.mcp_servers` is a read-only attributes list on each agent returned by `anthropic_beta_agents`, a data source in the Anthropic Terraform provider (public beta). Every entry has a nested attribute called `url`, which holds two Strings: the MCP server's `name` and its `url`. The inner `url` string is marked Sensitive in the schema; `name` is not.

```hcl
data "anthropic_beta_agents" "all" {}

output "first_mcp_server_name" {
  value = data.anthropic_beta_agents.all.items[0].mcp_servers[0].url.name
}
```